`apim-request-id` is an Azure API Management identifier found in the HTTP response headers of Claude in Microsoft Foundry. It travels alongside `request-id`, and both exist for debugging and tracing. Neither value is meant to be sent to support alone: include the two together, because the pair helps teams locate and investigate the request quickly across both Anthropic and Azure systems.